**We have a rule that must never be skipped, and I also want proof that tests really passed. Which Claude Code feature handles that?**

Hooks cover both needs. In Claude Code, hooks are the tool for enforcing non-negotiable rules, the ones that cannot be skipped. They can also gate turns on real test results, which makes them useful for verifying work as well as for configuration. Other configuration tools have different jobs: a lean CLAUDE.md carries instructions, skills package repeated procedures, and permission modes are chosen per job. The Claude Academy course Claude Code in Action teaches both uses of hooks.